# Worked example: reading Anthropic's review notices through Google Cloud

A platform engineer uses Claude through Google Cloud (Anthropic managed) and wants to see what notices Anthropic has sent the organization. The call for that is List Review Notices, a beta endpoint of the Claude API at `GET /v1/compliance/review/notices`.

She starts with the address. On this platform the request goes to `claude.googleapis.com`, and her Google Cloud project appears in the path through the variable `ANTHROPIC_GOOGLE_CLOUD_PROJECT`. The location segment reads `locations/global`. After it come `claudeOrganization/invoke` and then the endpoint's path.

Authentication is next. The Google Cloud request carries a bearer access token produced by the gcloud command-line tool. She wraps `gcloud auth application-default print-access-token` in `$( )` so that the shell runs it and drops the printed token into the `Authorization` header.

Last is the version header, `anthropic-version: 2026-10-21`, which holds the same value that the direct `api.anthropic.com` call sends.

```bash
curl https://claude.googleapis.com/v1/projects/$ANTHROPIC_GOOGLE_CLOUD_PROJECT/locations/global/claudeOrganization/invoke/v1/compliance/review/notices \
    -H 'anthropic-version: 2026-10-21' \
    -H "Authorization: Bearer $(gcloud auth application-default print-access-token)"
```

Two headers make up the whole request. Each notice in the returned `data` array has an `id` beginning with `rvn_`, a `message` with the text of the notice, and a `kind` whose `type` is `response_requested`, `warning`, `question` or `action_taken`.